**A 5-minute code and a setting that takes time to apply**

Two clocks matter when you repair app settings in the middle of linking a customer. The authorization code is good for 5 minutes, while a change saved in the Claude Console can need a few minutes to arrive at `auth.claude.com`. Until the code expires, you can resubmit it after fixing the setup, pausing and retrying if it is refused once more. After expiry, only a new approval from the customer helps. Resubmission is possible because the `unauthorized_client` error in linked billing (Claude Platform OAuth, beta) doesn't use up the code.